A news editor plans the business desk's week. He needs to know which economic figures are scheduled to come out, and also whether anything published lately has been changed, since a reporter may be quoting a number that was later revised.

Both needs are covered by one slash command in the FXMacroData plugin for Claude:

```
/release-context
```

The command reviews scheduled macro releases, which are publications of macroeconomic data, and recent publication or revision changes. The scheduled part helps the editor assign reporters for the days ahead. The part about recent changes bears on his worry over revised figures. It is one of six commands in FXMacroData, a plugin whose Claude marketplace listing describes official economic data, release calendars and actual release times.